**Q: After pulling our biggest spenders, how do I see each one's cap next to what they've used? And does an empty cap mean they're locked out? This is Claude Enterprise.**

Pass their IDs in batches to the Spend Limits API's effective limits endpoint. In the Python SDK, with a key holding `read:spend_limits`:

```python
import anthropic

client = anthropic.Anthropic()

effective_limits = client.beta.organization.spend_limits.effective.list(
    user_ids=["user_01AbCdEfGh", "user_01JkLmNoPq"], limit=100
)

for effective_limit in effective_limits:
    scope = effective_limit.scope
    if scope.type == "user":
        amount = effective_limit.amount or "unlimited"
        print(f"{scope.user_id}: {effective_limit.period_to_date_spend} of {amount}")
```

Every row returns the cap as `amount` alongside `period_to_date_spend`. An empty cap means the opposite of locked out: `null` is unlimited. The value `"0"` is different and means included usage only.